Consider a Java application that gives a Claude Managed Agents agent a custom tool for running a test suite. When the session requests that tool, the application has a check to make before it starts the tests. Some calls need confirmation first, and the tool runs only after the call is confirmed. Other calls are refused, and for those the application does nothing: it runs no tests and sends no result. The event states which case applies in its `evaluated_permission`, where `ask` means confirm before running and `deny` means never run or answer.